**Reporting a cost win as a speed win**

*Finance loves what prompt caching did to our Claude API spend. Can I list it under latency improvements in my quarterly writeup?*

Only if your timings moved. Cost and speed don't have to track each other here. With a short prompt, the time a cache read saves can be too small to measure even while the cost saving is large. Compare time to first token with and without caching. Should the seconds come out the same, caching is not a latency lever for that workload, and it belongs in the cost column alone. Whether to keep it then becomes purely a cost decision.